The charter amendment process defined for all Model Context Protocol (MCP) groups has two steps: a Lead or Core Maintainer proposes the change, and Core Maintainers approve it. Updates to the MCP Governance Working Group charter follow this process. Inside that Working Group, an amendment proposal needs consensus of the group first, and only then goes on to Core Maintainer approval.